Samir is creating the IAM Identity Center permission set for his architects, who will reach Amazon Bedrock through Claude Desktop on 3P with in-app AWS sign-in. He was about to paste in a broad policy, but he would rather grant only what inference requires.

The permission set takes an inline policy that allows Amazon Bedrock inference. The minimal version is:

```json
{
  "Version": "2012-10-17",
  "Statement": [{
    "Effect": "Allow",
    "Action": [
      "bedrock:InvokeModel",
      "bedrock:InvokeModelWithResponseStream"
    ],
    "Resource": "*"
  }]
}
```

It allows two actions, `bedrock:InvokeModel` and `bedrock:InvokeModelWithResponseStream`. The same policy applies to the named-profile approach. Bearer-token and identity provider sign-in deployments skip creating this permission set.